**Claude Tag's guest and shared-channel checks**

Before Claude replies in a Slack channel, Claude Tag checks that channel for two things: guest accounts and sharing across workspaces. The messages these checks produce resemble one another. Most of them are refusals, while one is a notice attached to a reply that Claude goes on to give. Each message has its own cause and its own fix, so an admin should match the exact message text before changing any setting.